# How to Word and Present a Payroll Flag in payroll-prep

These steps follow the anomaly rules of payroll-prep, a skill in Anthropic's Small Business plugin. They describe what the skill instructs Claude to do with a flag, a question about payroll data raised to the business owner.

1. **Leave the data uncorrected.** A missed clock-out has one true answer, known to the employee and the owner. Inserting the usual time yields a wrong paycheck that looks ordinary and goes unnoticed. The rules weigh ten seconds of the owner's attention against an employee's correct pay and the crew's trust in the system.

2. **Write all four parts.** State who (the person's name), when (the specific date or shift), what (both numbers, where two exist) and what it costs (the dollar impact, when it can be honestly computed).

3. **Never make up a cost.** A flag with an invented dollar figure is, in the rules' words, "worse than no flag at all". When hours are unknown, the flag says that the cost is unknown too.

4. **Group by person.** Sorting by flag type does not match how owners think. The owner's question is "what is going on with Marcus," not "show me all the missed punches."

5. **Rank people by the size of the open question.** Unknown hours come first, large dollar variances second and everything else last.

6. **Ask one flag at a time and record each answer.** A single batched confirmation defeats the purpose, because the owner will skim it.

A sample flag from the rules shows the style for a case where hours cannot be determined:

> Marcus, Thursday 3/12: clocked in 6:40 AM, never clocked out. Hours unknown. What did he work?